Copying and pasting caused a slip in a community radio station's playlist agent. The developer duplicated the code that approves a request, changed the event type so it would report the function's output, and left the ID field as it was.

Claude Managed Agents names that field differently in the two replies to a custom tool call, which is a request for a function the client runs. The approval event, `user.tool_confirmation`, takes `tool_use_id`. The output event, `user.custom_tool_result`, takes `custom_tool_use_id`. Both hold the same value: the `id` of the `agent.custom_tool_use` event. For an approved call in the TypeScript SDK, the confirmation is sent first:

```typescript
await client.beta.sessions.events.send(session.id, {
  events: [{ type: "user.tool_confirmation", tool_use_id: event.id, result: "allow" }],
});
await client.beta.sessions.events.send(session.id, {
  events: [{
    type: "user.custom_tool_result",
    custom_tool_use_id: event.id,
    content: [{ type: "text", text: "Track added to the 6 pm show." }],
  }],
});
```